A newsletter-drafting tool shows "Done" whenever its agent falls silent, and editors complain that some drafts were never finished. The developer had treated every stop as the same thing. In Claude Managed Agents (beta), a `session.status_idle` event means only that the agent has stopped and is waiting for input. The reason is in `stop_reason.type`, which takes one of three values.

`end_turn` means that the agent finished its turn or that the application interrupted it, and the next step is a `user.message` event whenever there is more work. `requires_action` means one or more tool calls need an answer. `budget_reached` means the session's tracked list cost hit its budget, which must be changed or removed. The tool should read this field before choosing a label. Even `end_turn` does not prove a draft is complete, since an editor whose stop button interrupts the session produces the same value.